The "Memory" option in Claude's "+" menu turns memory off for a single chat or Claude Cowork task. Open a new chat, click "+", and turn off "Memory"; Claude then won't use or add to memory there, and other chats and tasks aren't affected. The setting is fixed when the chat or task starts and can't be changed later. Turning off memory for a single chat is available on the web, Claude Desktop, and the latest version of Claude Mobile.